A clinician new to genomics has found a public sequencing study relevant to his research. He is unsure which reference genome or analysis pipeline applies, and he does not know what happens once the files are on disk.

Claude has instructions for both questions in the GEO/SRA reference of the nextflow-development skill, part of Anthropic's bio-research plugin. One instruction is to suggest an appropriate genome and pipeline based on the study's organism and data type. In the reference's GSE309891 example, a human RNA-Seq study is matched with genome GRCh38 and the nf-core rnaseq pipeline. The clinician still confirms that choice, since it is a user decision point. Another instruction is to return to the skill's main SKILL.md workflow after data preparation is complete. Once the FASTQ files are downloaded and the samplesheet is generated, pipeline execution continues at Step 1 of that main workflow.